Earlier Cowork cloud tasks carry on under Chat and Cowork unified, the new unified Claude experience for Enterprise plans, without Cowork or Cowork in the cloud being on. The condition is the member's role: it needs Chat and Code execution and file creation, and for scheduled tasks it also needs Scheduled tasks. Earlier tasks that ran on a member's computer are different, because they still need Cowork.